Pulling a single part out of a date in Databricks SQL takes one function per part: `YEAR(created_at)` for the year, `MONTH(created_at)` for the month and `DAYOFWEEK(created_at)` for the day of the week. Cutting a date down to its month, known as truncating to a period, can be written either as `DATE_TRUNC('MONTH', created_at)` or as `TRUNC(date_column, 'MM')`. Anthropic's data plugin, in the knowledge-work-plugins GitHub repository, records this syntax in its `sql-queries` skill.